**`tool_call` and `tool_call_response` parts for content blocks**

`tool_call` and `tool_call_response` are the OpenTelemetry GenAI message parts that represent tool activity in the message attributes of Claude API and Anthropic SDK spans.

| Anthropic content block | Message part |
| --- | --- |
| `tool_use`, `server_tool_use` | `tool_call` |
| `mcp_tool_use` | `tool_call` with `anthropic_mcp_server_name` |
| `tool_result`, `mcp_tool_result`, a server tool's result block such as `web_search_tool_result` | `tool_call_response` |

A `tool_use` block that has a `toolset_name`, such as `computer`, also gets `anthropic_toolset_name` on its part.